A project pinned to an old Anthropic SDK release has two ways to get user profile calls working on Claude Models on Google Cloud (Anthropic managed). One is to call the organization-level base URL, and the other is to install the latest client. Compare the pinned version first: the failing releases are C# `Anthropic.GoogleCloud` before 1.0.1, TypeScript `@anthropic-ai/google-cloud-sdk` before 1.1.1, PHP before 1.3.0, Java before 3.3.0, and everything before 2.3.0 in Ruby, Go and Python.